**Troubleshooting: setup of a Claude Enterprise MCP tunnel left something wrong**

This entry concerns the tunnel stack, the software that you run with Helm or Docker Compose for an MCP tunnel in Claude Enterprise. It assumes that the stack's setup component creates the certificates.

**Symptom: setup stored the wrong domain or ID.**
The stored value can be corrected. Anthropic documents the fix in a page of its own, titled Wrong domain or ID, apart from the general setup repairs.

**Symptom: claude.ai shows "Limit of 2 certificates reached", or setup fails at the limit.**
The tunnel already has 2 certificate authorities (CAs), which is the maximum. A CA signs the server certificate that identifies your proxy to Anthropic. Every CA certificate that isn't revoked counts, expired ones included. If one of the two is unused, revoke it. That action is among the documented setup repairs.

**Symptom: you need to repeat setup.**
Running setup again is the other repair that the Setup repairs page names. The setup component uses a setup token to add, view, and revoke the tunnel's CAs. An Owner or Primary Owner creates that token in claude.ai with a lifetime of 1 or 7 days and revokes it after setup, so the original may no longer be valid.

**Symptom: you need the details of a release.**
Look at the Releases page, which lists the versions and digests for Claude Enterprise MCP tunnels.